**Q: I noticed PR review notebooks in both the Managed Agents and Agent SDK folders of claude-cookbooks. Am I right that they review the same pull request?**

Yes. Both `CMA_review_pull_requests.ipynb` and `claude_agent_sdk/pr_review_crew/pr_review_crew.ipynb` read the `pr_review/` fixture in `managed_agents/example_data/`, so they follow the same sample pull request while finding, proving and fixing its bugs, in about 10 minutes. The fixture holds `tinyshop/`, a small shop service with its tests, and `patches/postage_quote.patch`, a pull request that adds a shipping quote button to the order page and brings a bug its own tests miss. It also contains three prompts: `prompts/find.md`, `prove.md` and `patch.md`.